**The Supersql Plugin for Claude: An Overview**

Supersql is a plugin listed in the Claude marketplace at claude.com/marketplace/plugins/supersql. Its listing describes it as a SQL client and database client for Postgres and SQLite files on a Mac. The plugin includes a Supersql connector, which connects to mcp.supersql.app, and a set of named skills, each devoted to one area of database or data work.

According to the listing, two kinds of work are available in Claude free and with no account. The first concerns SQL itself: a person can check, fix, convert and explain SQL written for Postgres, MySQL and SQLite. The second concerns files: a person can ask questions of a CSV, Excel, Parquet or SQLite file.

The listing names six subjects that the skills cover:

1. connecting to a database
2. a database health check
3. indexes
4. schema design
5. slow queries
6. moving to Postgres

Supersql is also the name of an application, and one skill, `supersql-app`, is about that application. The skill describes the Supersql app as a SQL client and database client for three kinds of device: Mac, iPhone and iPad. The app handles Postgres, SQLite, DuckDB and data files. A folder opened in the app becomes a project, and the data files in that folder appear as tables.

The listing gives different database names for different parts of the product. MySQL is one of the SQL dialects that can be checked, fixed, converted and explained in Claude, while the `supersql-app` skill's list for the app is Postgres, SQLite, DuckDB and data files.